The maintainer of a team's triage playbooks sees the same merge queue failure written up for the third time. He wants that knowledge in the playbook, and he wants the incident log to stop repeating itself.

Anthropic's On-Call Kit handles this through the "Graduation" rule in `lessons.md`. Either of two conditions triggers it: a tag accumulates 3 entries with the same mechanism, or an entry stops being a story and becomes a procedure, meaning a checklist someone could follow cold. The lesson is then promoted into that failure class's reference file by PR, under rule 9 of the kit's CLAUDE.md, and one pointer line replaces the old entries. The promotion is itself recorded as an entry, and the reference file's provenance points back to the log. In the template's examples, a webhook investigation graduated into `skills/triage/references/deploy-rollout.md`.